A vendor's request logs show an opaque string where the API key should be. For an agent running on Claude Managed Agents (beta) with an environment variable vault credential, that string is the sandbox placeholder, sent as is because no substitution applied, and the platform does not strip it in that case. One cause is that the client put it in a request part, header or body, that is disabled in `injection_location`. The other is that the host receiving the request is not covered by `allowed_hosts` in the credential's `networking` object.